**Q: I was printing MCP statuses from my Python Agent SDK client and saw a config with `"type": "claudeai-proxy"`. What is that, and can I use that type when configuring a server myself?**

It marks a server proxied through claude.ai, and it is output-only. The config that `get_mcp_status()` reports has the type `McpServerStatusConfig`, a union of the stdio, SSE, HTTP and SDK variants plus this extra one, `McpClaudeAIProxyServerConfig`. Its fields are `type` (`"claudeai-proxy"`), `url` (`str`) and `id` (`str`).

```python
McpServerStatusConfig = (
    McpStdioServerConfig
    | McpSSEServerConfig
    | McpHttpServerConfig
    | McpSdkServerConfigStatus
    | McpClaudeAIProxyServerConfig
)
```

`McpServerConfig`, the union for configs you write in the Python Agent SDK, doesn't include it. Code that reads status output should be ready for all five variants.